"Never pay a claim until the invoice check reports a match," reads the system prompt of a pet insurer's agent on `claude-opus-5-6`. The check takes minutes, so it runs through async tools on the Claude Messages API: the application answers the call with a `tool_result` block whose `status` is `"running"` and sends the outcome later in a second block.

The prompt sentence leaves the decision to Claude's reading of a tool result, which should never be the thing that holds back a payment, a refund or a deploy. With async tools, the application's own code is the main safeguard for such steps. The function behind the payment tool has to enforce the requirement itself: it looks in the insurer's records for a passed check on that claim and refuses the call when it finds none, whatever the conversation says.